**My script takes the last line of Claude Code's `stream-json` output as the final answer. Is that safe?**

No. When you run `claude -p` with `--output-format stream-json`, a `result` message is not guaranteed to be the last line. Another message, such as a task notification, can follow a result and start another turn, so position in the stream is an unreliable signal.

Parse each line as JSON and identify every `result` message by its `type` field. Handle each one you find rather than assuming there is only one. A successful `result` message holds any final response text, the running cost total, and session metadata, so it is the place to read the answer and the spend so far.